**Create Enrollment URL: the 200 response**

Create Enrollment URL (`POST /v1/user_profiles/{user_profile_id}/enrollment_url`, beta User Profiles API) answers a successful call with status 200 and a JSON body like this:

```json
{
  "expires_at": "2026-03-15T10:15:00Z",
  "type": "enrollment_url",
  "url": "https://platform.claude.com/user-profiles/enrollment/M3J0bGJxZ2ppMnptbnB1"
}
```

`url` is the link to send to the end user, `expires_at` is when it expires, and `type` is always `enrollment_url`. The endpoint is intended for Verification Portal links from Claude Platform on AWS, since the Claude API uses action URLs instead.